One integration can serve both Claude Console and Claude Enterprise organizations through the beta Usage and Cost Analytics API, but not every breakdown carries data for both. Asking for one that doesn't fit the organization usually yields `null` in all rows and a filter with no matches. An Enterprise organization sees this with the Console-only `api_key_id`, and a Console organization with the Enterprise-only `slack_channel_id`; `model` and `actor` work everywhere. A few dimensions return an error when they don't apply: `rbac_group_id`, `organization_id`, `claude_project_id`, project tags, and chat and session tags.